Activity recording can begin in more organizations than the one you're configuring. Every eligible organization tied to your Verification Portal profile gets the Compliance API when you accept the beta Enterprise Frontier Safeguards terms on Claude Models on Google Cloud (Anthropic managed), and one linked afterward may receive it as well. A Claude Console organization's parent organization and the others under that parent aren't reached through that relationship. In a Claude Console organization holding the feature, you have no way to disable the API yourself.